Jedify, a Claude marketplace plugin that supplies business context to users and their AI agents, claims in its listing that this context does not stay fixed. In the listing's words, "The context stays synchronized as your data and business logic change." Jedify's listing says the synchronization helps agents deliver results that are more accurate, consistent and trustworthy, across both analytical and agentic workflows.